The **Fix with Claude Code** prompt belongs to findings, the single risky acts that risk detection reports for sessions in self-hosted Claude Managed Agents. Select **Open in** to send it to Claude Code in the terminal or to Claude Desktop. It asks Claude Code to confirm the finding, propose the smallest change, and wait for your approval. Fixes that change a memory or pause an agent come with no prompt.